**My Claude Opus 5.6 stream ended with an `error` event partway through a strict tool call. The partial arguments look usable. Can I run the tool, or keep the call in history?**

Do neither. When you stream structured outputs or strict tool use from Claude Opus 5.6, check whether each tool call received its `content_block_stop` event. A call without that event is unfinished, however complete its input appears. Discard it: don't run it, and don't send it back to the API in a later request.

A stream with an unfinished call can end with an `error` event, as yours did, so have your streaming code handle that ending too.